# Four Claude Tag behaviors that new Slack users misread

Claude Tag brings Claude into Slack, where people address it as `@Claude`. Several things it does surprise newcomers, and each has a known explanation.

The first is a refusal. In a channel with even one Slack guest account, a mention can produce a notice that begins "Claude doesn't respond in channels that include guests". This happens when the organization restricts Claude in such channels, which is the default.

The second runs the other way: someone posts a top-level message with no mention, and Claude replies to it in a thread. A per-channel setting named **How Claude participates** governs this. It starts at **Respond automatically**, and changing it to **Only when @-mentioned** ends those replies. Where someone has told Claude which kinds of untagged messages to answer in a channel, Claude answers those kinds too.

Threads account for the third. One mention is enough for Claude to follow the whole conversation in that thread, so it may respond to a remark that one colleague addressed to another. A reply such as "only respond when I @-mention you" quiets it, and Claude follows the instruction for the remainder of the thread.

The fourth is harder to spot. Claude Tag can give a wrong answer in a tone of complete certainty. The usual form in Slack is incompleteness: Claude looked at a single source, or a single date range, and reported what it found as though nothing else existed. A confident tone therefore doesn't show that the search covered everything.